**How do I check whether prompt caching actually kicked in during a Claude Agent SDK run in Python?**

Read the `usage` dictionary on the `ResultMessage`, the event that closes each run. Three keys matter: `cache_creation_input_tokens` for cache writes, `cache_read_input_tokens` for cache reads, and `input_tokens`. Because `receive_response()` guarantees that `ResultMessage` is the last event it yields, you can collect the stream into a list and take the final item:

```python
async with ClaudeSDKClient(options=expense_options) as client:
    await client.query("Coffee, $6")
    messages = [m async for m in client.receive_response()]

usage = messages[-1].usage or {}
print(usage.get('cache_creation_input_tokens', 0))
print(usage.get('cache_read_input_tokens', 0))
print(usage.get('input_tokens', 0))
```

Here `expense_options` stands for your own `ClaudeAgentOptions`. The `or {}` fallback and the `0` defaults keep the code working when `usage` is empty or a key is absent.